`client.beta.sessions.events.stream()` and `client.beta.sessions.events.list()` are the Python SDK methods, in the `beta` namespace, for receiving Claude Managed Agents session events. They are preferred over a hand-rolled raw HTTP loop because they handle timeouts and retries sensibly. A custom loop built on `requests` or `httpx` has only per-chunk read timeouts and must enforce any hard deadline itself.